**Background upgrades for Homebrew and WinGet installs of Claude Code**

Someone who installed Claude Code with Homebrew or WinGet can have it run the upgrade command in the background, with a prompt to restart afterward. This behavior became available in version 2.1.129 (May 6, 2026) for those two package managers. Turning it on is a matter of setting `CLAUDE_CODE_PACKAGE_MANAGER_AUTO_UPDATE`.